**Q: Which Shopify trends does the review-reputation skill have Claude call out?**

The review-reputation skill in Anthropic's Small Business plugin names four order patterns as worth surfacing, because it treats customer behavior as an early signal of sentiment:

- **Fulfillment time drifting up** across a period. Claude compares the window (the period being analyzed) with the prior one and reports both numbers.
- **Repeat refunds** against one product or one date range.
- **Partial or split shipments** on the rise.
- **First-order customers who never came back,** expressed as a share of the window.

For all four, the skill tells Claude to report what the data shows and nothing beyond it.